`zoom-sdk-macos-6.7.6.75900` is the local Zoom Meeting SDK package for macOS, accompanied by `ZoomSDKSample` and native macOS app sources, that served as the check for one guide in a Claude plugin. Anyone who wants to know which SDK package that guidance was validated with can find this identifier on the line "Local package checked" in the Meeting SDK macOS Guide, which belongs to the partner-built Zoom plugin in anthropics/knowledge-work-plugins on GitHub.